**`MCP_INSPECTOR_SECRET_FILE`**

`MCP_INSPECTOR_SECRET_FILE` sets the path of the MCP Inspector's file secret store, the file that holds credentials when the `file` store is in use. All clients read it: web, CLI, TUI and `mcpdo`. Its default depends on the storage directory variable `MCP_STORAGE_DIR`. When that is set, the file is `secrets.json` inside it, and otherwise the file is `~/.mcp-inspector/secrets.json`.

```bash
MCP_INSPECTOR_SECRET_FILE=/data/secrets.json mcp-inspector --web
```